An interactive-fiction app plots Claude tokens hour by hour, and at 14:40 UTC the chart stops at the hour that ended at 14:00. The developer suspects a time-zone bug, but nothing is broken. The chart reads from the Usage and Cost API, the legacy Admin API for Claude Console organizations, which aggregates data into fixed intervals called time buckets and returns a bucket only after it ends. With `bucket_width=1h` the running UTC hour is absent, with `1m` the running minute, and with `1d` the current UTC day.

Costs follow the same rule at daily scale. In `/v1/organizations/cost_report`, a UTC day appears only after it is over, and the most recent day can still be incomplete. The chart should end at the last finished bucket, and the newest cost day should be labeled provisional.